**The "Chat" and "Cowork" options vanished from my message box. Did I lose Cowork?**

You still have it. When the message box no longer shows "Chat" and "Cowork" options, your account has the new Claude experience, which combines chat and Claude Cowork. There's no mode to pick beforehand. Describe your task in any conversation, and Claude takes it from there.

The new experience is available on Pro, Max, and Ultra plans. Team and Enterprise plans get it where "Chat and Cowork unified" is turned on. Because the selector is gone, instructions that tell you to select "Cowork" in the bottom left corner of the message box may not match what you see.